# Decision Guide: Approving a Personal Connector in a Shared Slack Channel

Claude Tag (Claude in Slack) asks before it starts using your personal connectors in a channel. These are the tools you added to your own claude.ai account, such as your email or calendar. Three questions help you choose an answer.

**Will approving give teammates my tools?** It will not. Other people in the channel can't use your personal connectors, so the number of people present does not change who can reach your calendar or inbox through Claude.

**Whose action is it?** It is yours. The task runs with your permissions, and Claude's work is recorded under your name. Approve tasks that you are prepared to have attributed to you.

**Who will read the answer?** Everyone in the channel can. Results that Claude posts to the thread stay visible there, just like any other work Claude does in a channel. This question should drive your choice:

| Choice | What Claude holds before posting |
| :- | :- |
| **Allow** | Results whose content looks sensitive; the rest post directly |
| **Allow with review** | Every result |

The sensitive-content check behind **Allow** is a screen, not a guarantee, and it does not consider whether others in the channel have the same access you do. Pick **Allow with review** for sensitive topics. Reviewing controls what posts but does not undo actions Claude already took, such as creating a ticket.

On the Enterprise plan, an admin can turn on **Require human review of every message that uses personal connectors**, which removes **Allow** from the prompt. The Team plan has no such switch.